The OpenSSL 3 requirement belongs to the repair that moves a Claude Enterprise MCP tunnel install onto a certificate authority (CA) that setup added after the stored CA was lost. The repair uses OpenSSL to check that the stored CA signed the stored server certificate. Helm installs are switched in the cluster, and Docker Compose installs are switched on the first host, the one where setup runs. Research preview tunnels need release 3.0.0 or later.